**My structured outputs class passed the Claude Java SDK's validation in `outputConfig`, so I figured the schema was safe. Then the API returned an error about it. How can both happen?**

The two checks don't cover the same ground. `outputConfig(Class<T>)` runs local validation, meaning the SDK examines the derived schema without sending a request. That check looks for unsupported constraint keywords, but it doesn't examine the values assigned to them. The Claude API validates the schema again when the request arrives.

```java
@Schema(format = "date")
public String publicationDate;
```

In this Swagger annotation, `format` is the keyword and `"date"` is the value. Replace `"date"` with an unsupported value and the class might still clear local validation, only to cause a remote error. Review your constraint values when you see this pattern.